An analyst submits a huge set of market-research questions to Claude, each one needing live web results, and notices that the job is slow to reach the end. One possible cause is deliberate pacing. Many requests in a Message Batch run concurrently, and unchecked they could use up the web-search rate limit that the organization has. To prevent that, the worker behind the Message Batches API throttles the `web_search` server tool for each organization, and very large search-heavy batches might finish later as a result.